A closing `screenshot` call is the usual last step of a batch action, meaning several `computer_toolset_20260801` calls that Claude returns in one response. With a model that supports the toolset, such as `claude-opus-5-6`, Claude typically adds it to observe the outcome before determining what to do next. It is a tendency and not a guarantee, so some batches end on a different action. A developer can prompt Claude, for example in the system prompt, to end every batch with a screenshot.